**An answer key with the proof attached**

Teachers give a quiz generator a link to a history article, and Claude drafts questions. They want each answer to show the sentence that supports it, along with its position in the article.

With `"citations": {"enabled": true}` on the Claude API's web fetch tool (citations are off by default), text blocks in the response can carry a `citations` array. A citation to a fetched text document is a `char_location` entry:

```json
{
  "type": "char_location",
  "document_index": 0,
  "document_title": "The Canal Era",
  "start_char_index": 812,
  "end_char_index": 861,
  "cited_text": "The canal cut travel time between the two cities."
}
```

The fields `document_index` and `document_title` say which document is cited. The pair `start_char_index` and `end_char_index` locates the passage, and `cited_text` quotes it. The answer key prints the title and quote, and uses the indices to mark the spot.